Forty lines of hand-written string splitting try to tidy up file paths in a beekeeping journal app, and its Python developer no longer trusts them.

For a Claude memory tool handler, the code that runs Claude's file requests under `/memories`, path validation should use the language's built-in path security utilities. In Python, examples are `pathlib.Path.resolve()`, which gives the canonical path, and `relative_to()`, which checks containment:

```python
from pathlib import Path

ROOT = Path("/srv/hives/memory").resolve()

def checked(path: str) -> Path:
    if path != "/memories" and not path.startswith("/memories/"):
        raise ValueError("Path must start with /memories")
    target = (ROOT / path[len("/memories"):].lstrip("/")).resolve()
    target.relative_to(ROOT)  # raises ValueError if outside ROOT
    return target
```

A request for `/memories/../../secrets.env` resolves outside `ROOT` and is refused. The handler calls this for every path in every command, and also watches for URL-encoded sequences such as `%2e%2e%2f`.